The S&P Global earnings-preview-beta report template, in the anthropics/financial-services repository, gives Claude an instruction about management quotes. Claude is to weave 3-4 of them into the page 1 executive thesis as blockquotes, placed where they support the thesis. Each quote is attributed to its speaker and to the earnings call. The template adds: "Do NOT create a separate "Key Management Quotes" section." The placeholder looks like this:

```html
<blockquote>"[Key management quote supporting a thesis point]" — [Speaker], [Q# FY####] Earnings Call</blockquote>
```